A developer who wants library documentation and code examples for a particular version brought into an LLM's context can get them through a plugin in the Claude marketplace. That plugin supplies an MCP server from Upstash built for up-to-date documentation lookup, and it draws its material directly from source repositories. Its name is Context7.